Riskified Beacon Integration is a plugin in the Claude marketplace that supplies Riskified developer tools for Claude Code. Its listing describes the plugin's job as automating the work of adding Riskified's beacon fraud detection to merchant storefronts. In the listing's own words, the plugin "automates beacon fraud-detection integration into merchant storefronts." The listing appears on claude.com at the path /marketplace/plugins/riskified-beacon-integration.